Most callers want something that a phone script never anticipated, and a scripted phone system can handle only the cases its script foresaw. Voice agents that reason, by contrast, can still deal with the unanticipated request. That is the case made in the description of an on-demand webinar on claude.com with Nikhil Gupta of Vapi and Marius Buleandra of Anthropic, titled "Voice and Intelligence: Building the Human Interface for Customer Experience".